Memory stores (public beta) give agents in Claude Managed Agents a place for knowledge that lasts beyond one session. Each store is a collection of small text documents, scoped to the workspace, and it persists across sessions. A session uses a store once the store is attached through the session's `resources[]` array. Without such an attachment the default applies: a session cannot see what the agent learned in earlier sessions.